A scheduled task is what Claude sets up to supply content such as a morning digest to a custom widget in Claude for iOS. Every run of the task counts toward your usage limits. Beyond those limits, runs use usage credits if you have them turned on. Custom widgets are Home Screen widgets that Claude builds in a chat for iPhone or iPad, and they are in beta on the Pro, Max, and Ultra plans.